A finance student keeps typing a company's name into a search engine and getting old reports. She wants phrasing that brings up the newest quarterly results.

The workflow in the earnings-analysis skill, part of the earnings-reviewer plugin in Anthropic's anthropics/financial-services repository, suggests web search queries for Claude to use:

```
[Company name] latest earnings results
[Company name] most recent quarterly earnings
[Ticker symbol] earnings latest quarter
```

Each one asks explicitly for the "latest" or "most recent" report instead of naming a quarter that someone expects to exist. The workflow's own examples include "Nike latest earnings results," which it says returns the most recent quarter reported, and "AAPL most recent quarterly earnings," which shows the latest Apple earnings. The date of whatever turns up still has to be checked against today's date, and if unsure, Claude is told to search again with different terms.